**Q:** srt's Linux scan for auto-protected paths uses ripgrep, so anything in `.gitignore` slips past it, doesn't it?

**A:** No. In Anthropic Sandbox Runtime (srt), ignore files (`.gitignore`, `.ignore`) hide nothing from the `ripgrep` scan for mandatory deny paths, and a directory of your own that it cannot read is denied whole. The real gap is elsewhere: a dangerous directory other than a repository's hooks is seen only if it directly holds a file, so below the working directory an empty or not-yet-existing one can be filled. Hooks are handled differently. A repository with no `hooks` directory gets an empty file in its place while a command runs, which stops `git init` from being run again there and a hook from being installed.